A freelance web developer on Windows wants her coding agent to use the tools installed under her user folder, but she worries it will also see her keys. Anthropic Sandbox Runtime (srt), whose Windows support is in alpha, offers a profile read grant that makes parts of the user profile readable to sandboxed commands, and that grant has two kinds of exclusions.

The first kind is protected paths, which hold credentials, keys or tokens. They are never granted, and they are explicitly denied to the sandbox group.

The second kind is a location left ungranted but not closed: `%LOCALAPPDATA%\Temp`. Nothing in it is readable through the grant, yet it carries no deny, because sessions and the library itself stage directories there. She can see what the grant did on her machine with `srt-win profile status`.